Anthropic's Founder's Playbook tells founders that they will never have certainty at the Idea stage, the research and validation phase before building, and that waiting for certainty is its own failure mode. The guide asks for a different threshold. A founder needs enough qualitative evidence that committing to an MVP, a minimum viable product, is a reasoned decision rather than an act of faith.